**`except` in web_fetch `url_sources`**

`except` is a nested attribute of both `client_tool_results` and `server_tool_results` in the `anthropic_beta_agent` data source, which the public beta Anthropic Terraform provider uses to retrieve a Managed Agents agent. It holds a `tools` list naming the tools whose results do not contribute URLs that web_fetch may fetch. The list has between 1 and 128 entries, each with a different name. An empty list is rejected; "all" is used to leave out no tool's results.

```
tools.agent_toolset_20260401.configs.web_fetch.url_sources.client_tool_results.except.tools
tools.agent_toolset_20260401.configs.web_fetch.url_sources.server_tool_results.except.tools
```